Start from the task when automating administration of a Claude Console or Claude Enterprise organization, with a credential already in hand. Reading activity records leads to the Compliance API, which in Claude Enterprise reads chats and files too. Reporting Claude Code use, or people's use of Claude in Claude Enterprise, leads to the Analytics APIs. Token usage and cost point to the Usage and Cost Analytics API. Managing the organization itself, such as its members, calls for the Admin API.